**Keeping AI outputs within a teacher's adopted curriculum**

A teacher who works from a high-quality instructional material (HQIM) should get outputs that fit the design logic of that curriculum. More broadly, the K-12 skills published in Anthropic's k12-teacher-skills repository are meant to help teachers operate inside the curriculum they have adopted. The rubrics that Anthropic and Learning Commons developed build this expectation into their Pedagogy (P) criteria as a commitment named curriculum coherence.